Proving that today's Access Transparency transparency log (beta) grew out of an older signed checkpoint takes one required number: the tree size recorded in that checkpoint. The number cannot be below 1 or above the tree size of the latest checkpoint. If the log's latest size is 1207, a value of 1180 is accepted, while 0 and 1208 both produce `400`. Send the number as the integer `from`, optionally adding the string `organization_id`, to the Compliance API route `GET /v1/compliance/transparency_log/consistency`.